Reopening an SSH remote session after quitting Claude Desktop leads to one of two results, unless the app refuses to start the session. Claude Desktop can rejoin the Claude Code engine on the host, and a running turn goes on. If it can't rejoin, for example after some app updates or a managed configuration change, it ends the engine and starts a fresh one from the transcript on the host. In that case a finished turn is shown in full, and a running turn is cut short.